After an AI agent sorted a week of incoming maintenance requests without a mistake, a property manager was ready to let it also book contractors and answer tenants. Claude Academy's checklist for human-agent teams recommends a slower path: extend trust a step at a time, and per kind of task. When an agent has handled one kind of task well several times in a row, the team widens what it may do on that task. A good record at sorting requests therefore supports giving the agent more room in sorting requests, such as assigning priority levels. Booking contractors is a different kind of task, and the agent builds its record there separately before its scope on it grows.